**Pre-launch checklist: connecting a Claude ticket classifier to your ticketing system**

A script that classifies support tickets with Claude still has to be fitted into the architecture of your greater ticket routing system, and proper integration means making some decisions about that fit. Work through these items before launch.

**For every project**

- [ ] List the APIs that your support ticketing system provides. The choice between a push-based design (the ticket system sends a webhook event to you) and a pull-based design (your code fetches tickets on a schedule) depends on them.
- [ ] Wrap the script in a service. Neither design lets you skip this step.
- [ ] Evaluate the workflow. You can build and evaluate it on the Claude Console at https://platform.claude.com/dashboard, and the classification recipe at https://platform.claude.com/cookbook/capabilities-classification-guide has detailed eval guidance along with more example code.

**If the design is push-based**

- [ ] Expose a public endpoint for the routing service, because this approach needs one.
- [ ] Confirm that the support ticket system sends its webhook event to the routing service, since that event is what triggers your code.
- [ ] Check that the service classifies the intent and routes the ticket after the event arrives.

**If the design is pull-based**

- [ ] Write down the schedule on which your code pulls the latest tickets.
- [ ] Check that the frequency isn't too high. A router that pulls too often might make unnecessary calls to the support ticket system.
- [ ] Check that the frequency isn't too low. Tickets are routed only at pull time, so long gaps between pulls might make routing overly slow.